A Claude API message that points at an uploaded file and used to work may start failing because the file's lifetime has run out. Referencing an expired Files API file makes the message fail. In PHP, with Anthropic SDK 0.43.0 or later and no beta header, the file object's `expiresAt` property shows the expiry time, which traces back to the `expiresInSeconds` value given to `$client->files->upload()`.